Getting back to an older conversation and finding an artifact can both be done from a single place in the Claude sidebar. For users on the Free, Pro, Max, or Ultra plan, working on the web or in Claude Desktop, one sidebar row holds chats and artifacts side by side. That row, announced in the Claude changelog on December 14, 2026 as the successor to the Artifacts row, is named Your library.